Printing every organization-owned plugin, most recent at the top, takes no manual paging code in Python. Iterating over the result object makes Anthropic's SDK request further pages from the Claude Enterprise Plugins API on its own:

```python
client = anthropic.Anthropic()

for plugin in client.organization.plugins.list(owner_type="organization", limit=20):
    print(f"{plugin.id}: {plugin.name}")
```

The method doing the work is `client.organization.plugins.list`. Here `owner_type="organization"` selects the organization's own marketplaces, and the output can run past 20 lines because `limit` is a per-page size.